Take the application ID URI or the application ID of your model gateway's app registration and add `/.default`. The result is the scope that a self-hosted Claude Managed Agents server requests Microsoft Entra ID tokens for, and the `azure` credential supplier requires it as `inference.credentials.azure.scope`. A gateway with one long-lived key uses the `env` supplier instead. In that case the server must learn which environment variable holds the key, and that variable's name goes in `inference.credentials.env.var`. Both settings apply only with the `gateway` inference provider.

```yaml
inference:
  credentials:
    supplier: env
    env:
      var: MODEL_GATEWAY_KEY
```